**Do I bring my own search backend and code runner?** *My understanding of tool use is that Claude only asks and my Go service does the work. So web search and code execution would need infrastructure from me, correct?*

Not for these two. Web search and code execution are Anthropic-defined tools that are server-executed: they run on the server side, and your service does not perform the search or run the code. The rule that you describe holds for client-executed tools such as bash and text editor, whose `tool_use` you handle locally. In the Anthropic Go SDK, you enable the server-executed pair by wrapping each struct in `ToolUnionParam` with its matching `Of*` field.

```go
Tools: []anthropic.ToolUnionParam{
    {OfWebSearchTool20260318: &anthropic.WebSearchTool20260318Param{}},
    {OfCodeExecutionTool20260120: &anthropic.CodeExecutionTool20260120Param{}},
},
```